**Q: When does compaction kick in by default on the Claude beta Messages API, and how large is the context at that point?**

The default is an input-token trigger of 150,000 tokens, unless configured otherwise. Compaction is the server-side request that summarizes the context being closed, and it is recorded as a `compaction` entry in `usage.iterations`.

While an input-token trigger is in effect, each `compaction` entry closes a context that had reached at least the threshold. The threshold is a lower bound, not an exact size: the context can exceed it by the final iteration's output and tool results. With the default setting, a compacted context held 150,000 tokens or more.